`workspace_id` errors on Claude Platform on AWS come in two forms with different symptoms. This setting, also available as `ANTHROPIC_AWS_WORKSPACE_ID`, routes requests to your Claude workspace. If it is missing, an SDK client such as Python's `AnthropicAWS()` throws while being constructed and sends nothing. If it is present but wrong, that is a cause to check once the server answers with a 403. The `ant` CLI is an exception: a missing workspace ID doesn't throw there, so confirm with `ant auth status`.